# Design note: a delivery report for telemetry destinations on Google Cloud

**Goal.** A team that uses Claude through Google Cloud (Anthropic managed) wants a daily table of its organization's telemetry destinations, the objects behind OpenTelemetry export, with the latest delivery results for traces.

**Data source.** The beta List Telemetry Destinations endpoint supplies the rows. On this platform the request goes to `claude.googleapis.com`, names the Google Cloud project in the path, and authenticates with a gcloud access token:

```bash
curl https://claude.googleapis.com/v1/projects/$ANTHROPIC_GOOGLE_CLOUD_PROJECT/locations/global/claudeOrganization/invoke/v1/organizations/telemetry_destinations \
    -H 'anthropic-version: 2026-10-21' \
    -H "Authorization: Bearer $(gcloud auth application-default print-access-token)"
```

**Columns.** The report draws on fields that appear on a destination in the API reference's example response:

- Identity: `id` and `display_name`. The example's `type` is `"telemetry_destination"`.
- Target: `endpoint_url` and `header_names`.
- Status and scope: `state`, such as `{"type": "enabled"}`, and `workspaces`, such as `{"type": "all"}`.
- Trace settings, from the `traces` object: `enabled`, `content_mode` (for example `"metadata_only"`), `endpoint_url` and `max_content_bytes`.
- Delivery results, from `delivery_health.traces`: `last_success_at`, `last_error_at` and `last_error`.
- Timestamps: `created_at` and `updated_at`.

The table puts `last_error_at` next to `last_success_at` so a reader can see which is more recent.

**Completeness.** Each response carries one page of destinations in `data` and a cursor in `next_page`. The job sends that cursor back as `page` and finishes only when `next_page` is null.

**Scope.** The job sends no `workspace_ids[]` filter, because the report covers the whole organization. A per-workspace version could add the filter, and it would still need the `state` column, since filtered results can include destinations in either state.